**How a required GitHub approval could come from a self-hosted session**

An approval that GitHub counts toward your required reviews can originate in a session on your own runners. Any GitHub credential readable by such a session gives Claude a direct path to GitHub, and Anthropic's service has no way to refuse an approval sent along that path. Keep this in mind when selecting a self-hosted environment for PR Steward, the feature that commits fixes to pull requests: its described limits on approving and merging cover sessions that Anthropic hosts, and nothing is described for self-hosted ones.